Choosing a model for a hiking-trail description writer comes down to two names: Claude Opus 5.5 and Claude Opus 5.6. The developer's organization already has zero data retention and wants to keep it rather than enable 30-day retention on a workspace.

Some Claude models require 30-day data retention. When a legacy zero data retention (Legacy ZDR) arrangement doesn't cover the one being called, the Claude API answers with a 400 `invalid_request_error` saying that the organization or workspace must have data retention enabled.

The two candidates lead down different paths:

* **Claude Opus 5.5** doesn't require data retention, so the app can use it and keep zero data retention.
* **Claude Opus 5.6** calls for a check first: the organization finds out whether it can become eligible under Legacy ZDR.

The trail app can run on Claude Opus 5.5 while that eligibility question is open.